Before setting next year's prices, a résumé-review startup needs two numbers for each career center it serves: what the center's Claude requests cost the startup, and what those requests come to at list price. Some centers pay from their own Claude organization through Linked billing, part of Claude Platform OAuth (a Beta Service).

The cost endpoint of the Usage and Cost Analytics API, called with an Admin API credential and grouped by `user_profile_id`, supplies both numbers.

| Field | Startup pays | Customer pays |
| --- | --- | --- |
| `amount` | The request's cost | 0 |
| `list_amount` | List price | List price |

`amount` is the same measure as **Your spend** on the Claude Console's User profiles page, which is the startup's own cost before Anthropic applies any credits. Summing `amount` answers the first question. Summing `list_amount` answers the second, since it holds the list price whichever side paid.